**Q: I keep two terminal windows open with Claude Code, and both load my mod. Does each one get its own copy of the data I save with `$.store`?**

No, they share it. A mod is a Claude Code plugin whose code hooks into events, and `$.store` is where it saves values that outlast a session. Every local session on your machine that runs the same mod uses one `$.store`. If the left window calls `$.store.set('count', 5)`, the right window gets 5 from `$.store.get('count')`, and it can also replace that value with its own `set`.

This sharing applies to local sessions. In an Anthropic-hosted cloud environment, Claude Code saves `$.store` on the session's VM, so a key saved only on another machine or VM resolves to `undefined` there.